**Q: The outage is over and I have to run the review meeting afterward. What would the Rootly plugin for Claude prepare for me?**

Use the plugin's `retrospective` skill, which prepares a Rootly post-incident review. A retrospective, in this sense, is the review held after an incident. The skill puts together five things: sourced metadata, a timeline, impact evidence, facilitation questions and action proposals. According to the plugin's listing in the Claude marketplace, it is meant both for retrospectives and for reviews of incident action items. The slash command `/action` is an alias for `retrospective`, so it leads to the same skill.